A game studio's level-design assistant swaps its consulting model partway through long design sessions. Those sessions include thinking blocks, and after a swap the studio has been restarting the conversation from scratch to get past 400 errors.

The assistant relies on the advisor tool (Claude Messages API, beta header `advisor-tool-2026-03-01`), in which an executor model asks an advisor model for guidance. Editing or removing that tool invalidates earlier thinking blocks, and an executor model that runs the prefix check can then return a 400 error.

To keep the session going, set `thinking.block_binding.prefix_mismatch_behavior` to `"drop_block"`. The API responds by dropping those thinking blocks. The setting belongs on the request where the tool changes and on every subsequent request in the conversation, not only the first. It is a beta setting with its own header, `thinking-binding-controls-2026-08-01`, sent alongside the advisor header.